**Clearing one channel's Claude Tag data**

One Slack channel's Claude Tag transcripts, memory, routines and published artifacts can be deleted without disconnecting the whole workspace. What its sessions left elsewhere stays: notes in shared workspace memory and transcripts in other channels go only when the workspace is disconnected. Tickets, pages and pull requests created in connected tools survive both controls. For this channel-sized deletion in Claude Tag, a Team and Enterprise product, open the channel's page, check the ⋯ menu and choose `Remove this scope` when it appears there.